For recurring Zoom meetings, the meeting ID is the less reliable of two available identifiers when an integration keeps records of meetings and their events. The more reliable one is the meeting UUID, and tracking by UUID is the practice advised in "Meeting Details with Event Subscription". That guide is part of the partner-built Zoom plugin in the anthropics/knowledge-work-plugins GitHub repository.